A cost decrease of over 30% in customer service operations, achieved while response quality improved, is one of the key results in an Anthropic customer case study. The result belongs to StubHub, the marketplace for live event tickets, which deployed Claude for customer support. The percentage applies specifically to StubHub's customer service operations.